Delete file does not reach two kinds of copies, which matters to Claude Enterprise organizations using the Compliance API. One is a copy of the file in a chat's session in the cloud. The other applies to a file uploaded to a chat with code execution on, where the chat keeps a copy for running code. The code execution copy goes away only when each chat that uses the file is deleted. Deleting a chat also deletes the sessions started for it, but not the sessions that those sessions started.